Workers at a seed company's catalog importer each drive one agent session, then take the next supplier file. After network trouble, a few workers stay stuck on files that finished long ago. Their TypeScript loop begins with `if (seenEventIds.has(event.id)) continue`.

That line hides the ending. A client reconnecting to a Claude Managed Agents session reads history with `events.list()`, then tails the live stream and drops duplicates by event ID. When the terminal event was in the history response, its ID is already seen, `continue` skips the exit checks, and the loop never finishes.

Deduplication must gate only the app's `handle()` call:

```ts
for await (const event of stream) {
  if (!('id' in event)) continue
  if (!seenEventIds.has(event.id)) {
    seenEventIds.add(event.id)
    handle(event)
  }
  if (event.type === 'session.status_terminated') break
  if (event.type === 'session.status_idle' && event.stop_reason.type !== 'requires_action') break
}
```

Both terminal checks now run for new and already-seen events alike.